**Failed WebFetch safety checks aren't cached in Claude Code**

The WebFetch domain safety check in Claude Code sends a URL's hostname to `api.anthropic.com` before the page is requested. When that check fails, for example because it was rate-limited with HTTP `429`, Claude Code doesn't cache the failure. A later fetch of the same domain runs the check again. For a rate-limited check, the message still tells Claude to make at most one later attempt and to stop if that one is rate-limited too.